A nonprofit's operations director uploaded a fundraising-gala plugin as a ZIP file last spring. The event is over, and she wants the plugin gone from her organization's Claude Team workspace instead of merely tucked out of sight.

Because the plugin was uploaded by hand, it belongs to a manual organization marketplace. As an Owner, she removes it by opening Organization settings > Plugins & skills, going to the "Inventory" tab and deleting the plugin there.

Setting the plugin to "Not available" would hide it from members but wouldn't delete anything. The route also differs for a marketplace synced from GitHub, where a plugin is removed by taking its entry out of `marketplace.json` and triggering a sync.